A bike-shop repair bot has answered a rider's first question, having asked the API to hold the conversation. Now the rider has a follow-up, and the developer's habit is to attach the system prompt and history again.

On a message thread (the Messages API beta that keeps a conversation server-side for a short time), the follow-up is a continue request. It carries only the messages since the previous response. It omits `system` and `tools`, since the thread keeps the create request's values, and sending either returns a 400 error. In the Python SDK, with `first` as the response that created the thread:

```python
second = client.beta.messages.create(
    model="claude-opus-5-6",
    max_tokens=1024,
    messages=[{"role": "user", "content": "Which wrench do I need?"}],
    thread={"type": "continue", "previous_message_id": first.id},
    betas=["message-threads-2026-08-12"],
)
```

The third turn points to `second.id`, and each turn after that uses the newest response `id`.